Every answer Daniel has received while planning his father's retirement party with Claude has been correct. Still, he reads on his phone between shifts, and the replies in this conversation have been longer and more formal than he can use. He isn't sure that counts as a real complaint.

It does. The AI Fluency framework, covered in Claude Academy's AI Fluency Framework Foundations course, names this kind of evaluation Performance Discernment. It is one of three types of Discernment, the competency of evaluating AI work, and it concerns how the AI behaves within the collaboration process itself, including whether its communication style is effective for your needs.

Daniel judges the interaction apart from the party plan's content. Having concluded that the style doesn't fit, he tells Claude he wants short, casual replies.